Anthropic's Operations plugin (anthropics/knowledge-work-plugins) needs no integrations: every command and skill works standalone from details that the user provides. Its README says that MCP (Model Context Protocol) connectors leave it "supercharged", with these pairings:

- Vendor reviews: procurement, knowledge base
- Process documentation: knowledge base (existing docs)
- Change requests: ITSM (IT service management), project tracker
- Capacity planning: project tracker (workload data)
- Status reports: project tracker, chat, calendar
- Runbooks: knowledge base, ITSM